**Kemory Plugin**

The Kemory Plugin is listed on the Claude marketplace and gives Claude persistent cross-session memory, meaning memory that carries over from one session to the next, by way of Kemory. Its listing describes three parts working together: hooks that keep recall quality improving, a skill for using memory well, and session capture. Session capture is opt-in. The claim that recall quality keeps improving comes from the plugin's own listing.